**Claude Security plugin: trust condition for pull request review**

Pull request review in the Claude Security plugin for Claude Code, a beta feature that runs as a GitHub Actions job, comes with a warning from Anthropic. It should be used only in a repository where everyone who can push is trusted. The reason is that text or code in a pull request can steer the scan, have the scan run that code, and use the job's credential.